A law firm's general counsel has been asked to write the firm's first rules on using AI tools and is facing a blank page. Meanwhile, practice groups keep sending her new tools and use cases to approve.

The AI Governance Legal plugin for Claude covers both problems. According to Anthropic's guide for the legal industry, it ships with a policy-starter skill that drafts a firm AI policy from published model policies; a skill is a reusable, encoded workflow that teaches Claude a specific task. For incoming requests, the plugin triages AI use cases against the user's governance tiers, runs impact assessments, and reviews vendor AI terms. Once a policy exists, it checks whether that AI policy has kept pace with the organization's practice. She can run the plugin in Claude Cowork or the Microsoft 365 add-ins and approve its outputs herself.